**Q: I've been on call for years and I don't trust black boxes. If I ask Grafana Assistant about a misbehaving service, what does it do, and can I follow its work?**

When prompted about a service issue, Grafana Assistant navigates through logs and metrics, identifies errors and analyzes latency patterns. It then provides a root cause analysis with recommended actions. The work is visible: according to Anthropic's case study on Grafana Labs, the Claude-powered assistant breaks complex observability tasks into logical steps and shows its reasoning and tool usage throughout. An engineer can see which steps it took and which tools it used along the way.